**`system`, `tools` and `messages` in the preserved-thinking check**

`system`, `tools` and `messages` are the three parts of a Claude API request that the preserved-thinking check compares. The check runs on models with preserved thinking, such as Claude Fable 5.2, and requires a replayed `thinking` block to match the conversation that produced it. Unless specific files or directories are named as the scope, a migration covers each code path that builds or touches the `system` prompt, the `tools` array or the `messages` array between two requests of one conversation.